**Building the HTML artifact for a month-end close: the close-month layout**

In Anthropic's Small Business plugin (anthropics/knowledge-work-plugins), the close-month skill tells Claude to present the merged month-end close as one HTML artifact. The merged close brings together the reconciled books from `month-end-prep` and the forecast from `cash-flow-snapshot`. The skill's instructions for the page amount to these steps.

1. Apply the house artifact style, which the skill references at `../../shared/artifact-style.md`. Keep the chat recap and the packet files as well, because the artifact supplements them and never replaces them.
2. Show three figures as stat tiles: revenue, margin percent and the 30-day forecast midpoint. Each figure's comparison appears as a context line.
3. Put the reconciliation and the flagged items (uncategorized transactions, suspicious duplicates and missing receipts) in a table. Amounts use tabular-nums, and every row carries a status pill.
4. Give the 30/60/90-day forecast a panel of its own.
5. Finish the page with the open-items checklist.

The status pill is a small label that takes one of three values:

| Pill | State of the row |
|---|---|
| good | reconciled |
| warn | skipped |
| critical | unresolved |

Skipped items show up outside the artifact too. The skill lets an owner explicitly skip a flagged item instead of resolving it, and the table marks that row with a warn pill. The one-paragraph chat recap that ends the run must also list whatever was skipped rather than resolved, which gives the owner a record to return to later.